**I don't want the app that Anthropic's long-horizon coding agent demo generates to open to empty screens. Can the build plan include example records for it to load?**

It can, and the template has a place for exactly that. The last section of prompts/BUILD_PLAN_TEMPLATE.md in the archived riv2025-long-horizon-coding-agent-demo repository is `<sample_data>`. It asks you to provide realistic sample data that the agent should seed into the application, including sample values for each entity type the app manages. The template gives two reasons for the section: seeded data helps with testing, and it makes demos look realistic.